Recording timestamps on important events lets a team replay those events afterward as targeted evals, and Anthropic reports that this approach has worked for it internally. The technique addresses environments where internal systems are hard to replay and where user engagement is hard to simulate. Those are the conditions under which, according to "Building agents: When to fold subagents into your main agent loop" by Diane Sarkis, it can be complex to build task-completion evals for an agent.